**A `ConfigChange` audit hook for Claude Code**

A `ConfigChange` hook with an empty matcher can write an audit log of changes to settings and skills files during a Claude Code session. It goes in `~/.claude/settings.json` and uses `jq`:

```json
{
  "hooks": {
    "ConfigChange": [
      {
        "matcher": "",
        "hooks": [
          {
            "type": "command",
            "command": "jq -c '{timestamp: now | todate, source: .source, file: .file_path}' >> ~/claude-config-audit.log"
          }
        ]
      }
    ]
  }
}
```

Each event appends one JSON line holding the timestamp, source, and file path; some changes skip the hook. To test it, edit a settings file in another editor while a session is running, then open `~/claude-config-audit.log`.